**Designing tools that hand back less**

A public library chatbot has one catalogue tool, and it returns every loan a branch has recorded. A reader asking when a single book is due causes thousands of records to enter Claude's context, each billed as input on the Claude API.

Tool design is the lever. Prefer narrow accessors, which fetch one specific item, over broad data dumps. The standard contrast comes from insurance:

```
get_policy(claim_id)    # narrow: prefer this
get_all_policies()      # broad dump: avoid
```

The library's equivalent is a tool that takes one loan's identifier. Where a list is truly needed, give the tool `limit`, `fields` and `date_range` parameters, so Claude can ask for ten loans, titles and due dates only, from this month. Since this edits `tools`, roll it out to new conversations where possible; one in flight restarts its cache.